Two agents power a warehouse-planning product on Claude Managed Agents. One tags incoming delivery notes, and the other redesigns a whole pick route. The developer wants them to work at different intensities and has been padding their prompts with "keep it quick" and "take your time."

A configuration setting covers this. On July 22, 2026, Claude Managed Agents began accepting an `effort` level on an agent's model configuration. The placement matters: `effort` goes inside the `model` object of the request that creates the agent, not beside it at the top level.

Because the level belongs to the agent's model configuration, each agent carries its own. The developer creates the tagging agent with a lower `effort` level and the route-planning agent with a higher one, then removes the pacing phrases from the prompts.